**JSON-only instructions pass validation but can cost Claude its citations**

A JSON-only instruction is prompt wording that tells Claude to emit JSON and nothing else, for example:

```text
Return only a JSON object, no other text
```

With citations enabled on a document, the Claude API accepts such wording in a system prompt or a user prompt, and the request succeeds. No error signals a problem, yet the response might carry few citations or none at all. Prompts of this kind should be avoided whenever cited answers are needed.